**Q: After building on the SDK browser toolset, I've been asked to add desktop control. What new concepts come with it, and does my earlier security review carry over?**

The two beta toolsets in the Python and TypeScript SDKs sit on different tools. The browser toolset uses the browser use tool, through which Claude navigates, reads and interacts with webpages. It has member tools and a `browser_state` block. The computer toolset uses the computer use tool, where Claude receives desktop screenshots and works the mouse and keyboard. It comprises 17 tools and brings coordinates and image limits. The SDK doesn't resize a computer toolset's images, and the API rejects an image over the model's limits. Each tool has its own security considerations, so review the computer use tool's considerations separately.